**SEP-2596 and earlier MCP deprecations**

SEP-2596 is the feature lifecycle and deprecation policy of the Model Context Protocol (MCP) specification. Its transition provisions reclassify two items as Deprecated, the state for features that remain specified but are scheduled for removal. The two items are the HTTP+SSE transport and the Sampling `includeContext` values `"thisServer"` and `"allServers"`. Both were already described as deprecated before the lifecycle policy existed.